**Decision guide: who and what suited the August 2025 Claude in Chrome pilot**

Anthropic's August 25, 2025 post "Piloting Claude in Chrome" described the testers it wanted for its browser extension, which lets Claude take actions in Chrome for a user. These questions follow the criteria and advice given at that time.

*Was the person at ease letting Claude act for them?* The pilot called for trusted testers who were comfortable having Claude take actions in Chrome on their behalf.

*Was the setup safety-critical or otherwise sensitive?* If so, it fell outside what Anthropic was seeking, because the company asked for testers who did not have such setups.

*Did a given site involve financial, legal, medical, or other sensitive information?* Anthropic recommended avoiding Claude in Chrome on those sites. Its advice was to begin on trusted sites and to stay mindful at all times of what data Claude could see, and its Help Center carried a detailed safety guide.

*What risk was still open?* The main concern was prompt injection, where instructions hidden in websites, emails, or documents trick an AI into harmful actions. Anthropic noted that attackers keep devising new forms of it. It also acknowledged that tests run inside the company can't reproduce real-world browsing in its full complexity, including what people ask for, which sites they open, and how malicious content shows up in practice.

*Would user controls stay the same?* At the pilot's start, users could grant or revoke Claude's access to specific websites, and Claude asked before high-risk actions like publishing, purchasing, or sharing personal data. Anthropic said it would develop more sophisticated permission controls based on what it learned about how users want to work with Claude in their browsers.